**Allowing most claude.ai connectors but not all**

An organization running Claude Code with `managed-mcp.json` may want users to regain their usual claude.ai connectors, minus one or two. The unwanted ones go in `deniedMcpServers`, because the allowlist and denylist still filter connectors once they are let back in. Plugin-provided servers don't return, since only connectors that Claude Code fetches for itself are affected. The managed setting that restores the connector set users would have without the file is `allowAllClaudeAiMcps`.